**Q: I use `opusplan` in Claude Code. If I turn on the 1M context window, Opus will keep planning through a huge conversation, right?**

You can get the larger window, but the planning limit stays. `opusplan` is the alias that uses `opus` in plan mode and `sonnet` for execution. Where `opus` and `sonnet` don't have the 1M token context window by default, request it by setting the model to `opusplan[1m]`:

```
/model opusplan[1m]
```

Even with `opusplan[1m]`, plan mode switches to Sonnet once the conversation passes 200K tokens. When you want `opus` back for planning in a conversation that long, run `/compact`.